Pay equity analysis, promotion rates by group, the hiring funnel viewed by demographic (called pipeline diversity), and representation across level, team and function all measure diversity in a workforce. Anthropic's knowledge-work-plugins repository gathers these four as the diversity metrics of people-report, a skill in its human-resources plugin that generates headcount, attrition, diversity and org health reports.